# Questions and answers: default effort versus recommended starting effort

In the Claude Messages API, `output_config.effort` controls how many tokens Claude spends. Omitting it applies the model's default.

**Is the default always the place to start?**
No. Claude Opus 4.7 and Claude Opus 4.8 default to `high`, yet `xhigh` is their recommended start for coding and agentic use cases. You get `xhigh` only by setting it explicitly, for example `output_config={"effort": "xhigh"}` in Python. `high` serves most other intelligence-sensitive workloads. On Claude Opus 4.7, move to `max` only when evals show measurable headroom at `xhigh`.

**Why might an Opus upgrade change results when my request has no effort value?**
Claude Opus 5.5 defaults to `medium`, whereas Claude Opus 5 and earlier Opus models default to `high`. The unchanged request lands one level lower. Begin at `medium` on Claude Opus 5.5, try several of its five levels on your tasks, and allow a large `max_tokens` at `xhigh` or `max`.

**Did Sonnet shift in the same way?**
Yes. Claude Sonnet 5.6 defaults to `medium`, a level beneath earlier Sonnet models with effort support, and its calibration differs from Claude Sonnet 5.5's. Retest after migrating. Its adaptive thinking never turns off, so effort is the main lever on thinking and request cost.

**Where does Claude Haiku 5.5 start?**
It starts at `medium`, both the default and the recommendation for most work, agentic coding included. This model, built for high-volume, latency-sensitive tasks like classification, extraction and routing, supports all five levels. Pick `high` for knowledge work, longer agent tasks and strict instruction following. Reserve `xhigh` and `max` for gains proven by evals, and compare Claude Sonnet 5.6 on performance, cost and speed.